**How much warning does the `/keys` response give before the Access Transparency log starts signing with a different key?**

That depends on which of two changes is happening to the transparency log (beta).

- **Rotation:** this is a cutover. From some checkpoint onward, the new key signs new checkpoints instead of the key it replaces. When the rotation is planned, the new key is already in the `log_keys` array before its first signature.
- **Addition:** Anthropic puts another key beside the current one. Here `log_keys` lists the key after it has begun signing.

So `GET /v1/compliance/transparency_log/keys` gives advance notice for a planned rotation but not for an added key. Separately, Anthropic announces a planned new key in its published key fingerprints table at least 30 days before that key signs a checkpoint.